Real data reaches the dashboard as JSON embedded in the HTML file, whichever route it takes. Pasted or uploaded data gets parsed and cleaned by Claude before that embedding happens. With a connected data warehouse, Claude instead runs queries for the data it needs and places the results in the file. Both routes belong to the data-gathering step of the `/build-dashboard` skill in Anthropic's Data Analyst plugin, found in anthropics/knowledge-work-plugins.